A Python lab-automation agent starts instrument runs that take minutes and reports their results to Claude afterward. To add server-side `fallbacks`, a beta feature, the developer switched the request to `client.beta.messages.create` but left the old type annotations in place, unsure what replaces them.

The loop uses async tools on the Claude Messages API, answering slow calls with `status: "running"` and declaring the wait tool. In the Python SDK, the beta types support both, and they come from `anthropic.types.beta`. The old import was:

```python
from anthropic.types import ContentBlock, MessageParam, ToolResultBlockParam, ToolUnionParam
```

The new one is:

```python
from anthropic.types.beta import (
    BetaContentBlock,
    BetaMessageParam,
    BetaToolResultBlockParam,
    BetaToolUnionParam,
)
```

Each annotation then takes the matching name: `list[ToolUnionParam]` becomes `list[BetaToolUnionParam]`, and `list[MessageParam]` becomes `list[BetaMessageParam]`. The request also sends the beta header for `fallbacks`; async tools need none of their own.